**Q: We're consolidating workspaces in the Claude Console this quarter. Any that I should leave alone because of Linked billing?**

Yes: the default workspace of any Linked billing app that has a linked customer. Linked billing is the Claude Platform beta in which customers pay for Claude usage in your product through their own organization, and the default workspace (the app's `connection_token_workspace_id` setting) is where requests using customers' own OAuth access tokens run.

Archiving that workspace revokes every OAuth token that runs in it, and the action can't be undone. Before you archive anything, open each OAuth app's **Client authentication** tab, note which workspace it shows as the default, and keep those workspaces off your archive list.